Reviewing a contractor's new Zoom app, an events producer sees a permission written as a string of words joined by colons and wants to read it without asking for a translation. That string is a granular scope, Zoom's fine-grained OAuth permission for new apps. The Zoom plugin's zoom-oauth skill gives its format and an example:

```
<service>:<action>:<data_claim>:<access>
meeting:read:list_meetings:admin
```

The service is a part of Zoom such as `meeting`, `webinar`, `user` or `recording`. The action is `read`, `write`, `update` or `delete`. The data_claim is a data category, such as `participants` or `settings`. The access part is empty for user access, or else `admin` or `master`. Read left to right, the example covers the meeting service, the read action, the `list_meetings` data claim and admin access. All granular scopes are listed at https://developers.zoom.us/docs/integrations/oauth-scopes-granular/.